"A clearly-marked gap is worth more than a papered-over one" is the reason the judge sub-agent in a math-proof siege run is asked to be honest about what it could not prove. The final `proof.md` reflects this: after the answer and the complete argument comes a short "Status" section, which says plainly whether the main claim is fully proved and lists the remaining gaps. A brief "Other routes" section comes after it. These requirements belong to the FINALIZE BRIEF of `/math-proof:siege`, in the math-proof plugin for Claude Code.